**Password reset emails are not sent by the sample code**

Delivery of the password reset email is left unimplemented in the authentication example from Anthropic's guide "Scaling agentic coding across your organization". The code carries the comments "In production, implement actual email sending" and "For now, this is a placeholder", followed by a bare `pass` statement. Anyone taking the appendix's sample `auth_system.py` to production has to write that logic, and the method that needs it is `_send_reset_email`.